**Q: I'm building a web video app with the Zoom Video SDK. How do I find out when the person sharing their screen jumps to a different window or tab?**

Listen for `share-content-change`. The Zoom Video SDK for Web fires this screen share event when the sharer switches windows or tabs, and the payload carries one field, a numeric `userId`:

```typescript
client.on('share-content-change', (payload: {
  userId: number;
}) => {});
```

The event is listed in the events reference that ships with the Zoom plugin, a partner-built Claude plugin in the anthropics/knowledge-work-plugins repository on GitHub. Starting or stopping a share is reported by a different event, `active-share-change`, so use `share-content-change` for the case where the sharer moves to another window or tab.